**Adding tools and extensions without a terminal command**

Sofia, a product manager who fixes small bugs, uses the Code tab in Claude Desktop. A teammate's onboarding notes tell her to run `claude mcp add` and `/plugin`, and she wonders whether she must learn the terminal to hook up an issue tracker and install an extension.

Those notes describe the Claude Code CLI. There, MCP servers (programs that connect Claude to external tools) are added with the `claude mcp add` command or a `.mcp.json` file, and plugins are managed with the `/plugin` command.

Desktop has graphical counterparts. Sofia adds MCP servers through the Connectors UI, which covers local and SSH sessions, or relies on the shared configuration files: in local sessions, servers in `~/.claude.json` or `.mcp.json` work in both interfaces. For plugins she uses the Plugin manager UI.